`Omit<BetaBrowserToolsetOptions, "browserState">` is a handy type for the options of a TypeScript driver for Claude's browser use tool (beta toolset), since the subclass fills in `browserState` itself. That required option is a function given to `super()`, returning every open tab and the changes since the last report. `Backend` is your own automation wrapper.

```typescript
constructor(
  private backend: Backend,
  options: Omit<BetaBrowserToolsetOptions, "browserState"> = {}
) {
  super({
    ...options,
    browserState: () => ({
      tabs: backend.tabs().map((tab) => ({
        tab_id: tab.id,
        title: tab.title,
        url: tab.url,
        active: tab.id === backend.active
      })),
      state_changes: backend.drainChanges()
    })
  });
}
```